Tomasz maintains a desktop agent that connects to many Model Context Protocol (MCP) servers. He wants it to browse the folders inside served skills (directories of agent instructions built around a `SKILL.md`), and he plans to send the request everywhere and catch whatever fails.

SEP-2640, the MCP Skills Extension (Final, created 2026-04-23), forbids that approach. Its folder-listing method, `resources/directory/read`, is gated behind `directoryRead`, a boolean setting that defaults to `false`. Clients MUST NOT call the method against a server that has not declared `directoryRead: true`. Tomasz should check the server's capabilities for this declaration first:

```json
{
  "capabilities": {
    "extensions": {
      "io.modelcontextprotocol/skills": {
        "directoryRead": true
      }
    }
  }
}
```

If the value under `io.modelcontextprotocol/skills` is an empty object, the server supports the extension with no optional features, and his agent must not send directory reads to it.